Picture a tool that pulls contact details out of emails with Claude Opus 5.6 and structured outputs, where the schema requires a phone number. Some emails contain none. The model can then invent a number or return output that misses the schema, and repeating the request might change nothing. The fix is in the schema, for strict tool use as well: make the field optional or permit `null`. Instructing the model to answer `null` requires that the schema accept `null`.